A furniture designer in a small studio sends a supplier a link to a spec document she wrote, and the supplier, who works at a different company, asks whether he can keep his own copy on his laptop. She wrote the spec in Claude Docs, and since December 2, 2026 the answer is yes for most docs. On that date Anthropic announced that people you share a doc with in Claude Docs can export most shared docs at any access level, and this includes people outside the sharer's organization. The supplier does not need to be an editor or belong to her studio. He opens the shared doc, clicks Export, and chooses a format such as PDF or Word. The announcement says "most" docs, so it does not promise that every shared doc can be exported.